**Worked example: predicting an LLM judge's verdicts**

The Claude Cookbook guide "Retrieval augmented generation" (July 2, 2024) evaluated answers about Claude with Claude 3.5 Sonnet acting as judge. The judge reads a Generated Answer beside a Correct Answer and asks whether the substance matches. Different phrasing and harmless additions are accepted. A missing critical point or a contradiction is rejected. Two cases from the recorded run show the rule at work.

**Case 1: starting with Claude on Bedrock.** The Correct Answer, written for older Claude 3 models, gave two initial setup steps: install and configure the AWS CLI, and install an SDK for accessing Bedrock. The Generated Answer began with authentication and client creation.

*Reasoning.* Authentication and client creation come after setup. The answer skipped the AWS CLI prerequisite and never explicitly mentioned installing an SDK. Verdict: incorrect.

**Case 2: preparing a classification evaluation.** The Correct Answer listed two steps to take before running a classification evaluation on Claude: develop test cases, and look at Anthropic's guide to developing test cases. The Generated Answer listed developing test cases and building a strong input prompt.

*Reasoning.* The first step matches. The second is a different step, which makes it a difference of substance, and one match out of two does not earn a pass. Verdict: incorrect.

**Writing the verdict down.** The judge replies in XML, with an `explanation` element and an `is_correct` element inside a `content` element. A shortened verdict for Case 2 would read:

```xml
<content>
<explanation>The Generated Answer misses the step of consulting
Anthropic's guide to developing test cases.</explanation>
<is_correct>false</is_correct>
</content>
```

A passing answer has the same structure with `true` in `is_correct`.